**Q: Our proxy chops off compressed responses partway, so Claude Code replies break. Can I turn compression off? We also use self-hosted runners, so I planned to set it everywhere.**

You can ask for uncompressed responses, but leave the runners out of it. Claude Code 2.1.331 (November 23, 2026) added the environment variable `CLAUDE_CODE_DISABLE_RESPONSE_COMPRESSION` for exactly this case: it makes Claude Code request uncompressed model responses when it sits behind a proxy that cuts compressed ones off.

The release attached a warning. At 2.1.331 the variable was not yet advised for self-hosted runners or for Remote Control. Apply it to the regular Claude Code sessions affected by the proxy instead of rolling it out to every environment.